An eval audit report is selective by design. Written after checking the soundness of an eval that compares models, prompts or configurations on the Claude Platform, it covers the handful of issues that matter for the decision the user is making. It avoids being either preachy or exhaustive. The reason is practical: a report that lists every deviation from an ideal eval buries the few findings that actually bear on the decision among many that do not.